**I block auto-compaction with a PreCompact hook. Usually nothing happens, but sometimes my request dies with a context error. I thought blocking was harmless?**

It's harmless in only one of two cases, and the difference is why Claude Code started the automatic compaction.

When compaction is proactive, meaning it began before the context limit, blocking it makes Claude Code skip the operation, and the conversation carries on uncompacted. That's the quiet behavior you normally see.

When compaction is a recovery step, the API has already returned a context-limit error and Claude Code is compacting to get past it. A `PreCompact` block at that point lets the underlying error surface, and the current request fails.